**When pretraining cannot answer the question**

Suppose a team asks which vendors are connected to an incident described only in its own documents. With no prior knowledge of that corpus, `claude-sonnet-5-5` cannot answer from the bare question. On a well-known topic the bare question may get a correct reply, but that reply rests on pretraining and not on the team's documents. The Claude Cookbook's knowledge graph guide addresses both cases by putting extracted edges in the prompt, so that each claim points to an edge and each edge comes from a particular document. The guide calls this the grounded answer.